The engineering lead at a honeypot-analytics company has been asked to get the team onto Claude Mythos 5.2. His to-do list says only "figure out who lets us in".

Access runs through Anthropic's verification programs, and only organizations verified through one of them can use Claude Mythos 5.2. The way to request access is to apply to the program that covers the organization's use case. The Cyber Verification Program, described at https://support.claude.com/articles/14604842, is one such program and the natural one for him to read first. It is an example of these programs, so an organization doing different work applies to whichever program covers what it does. His task therefore becomes two steps: match the company's use case to a program, then apply to it. Claude Fable 5.2 is the same model, with identical specifications and pricing.